**Q: Three requests landed on my desk this week: a developer wants help with coding tasks, one team wants an agent in a process they run, and another team wants Anthropic to host theirs. One product or several?**

That is three products, one per request. Point the developer to Claude Code, the agentic coding tool for delegating coding tasks to Claude. The team that wants to operate its own process should use the Claude Agent SDK, which is for building agents that run in a process you operate. The team that wants hosting should use Claude Managed Agents, where agents run in Anthropic's managed infrastructure. All three provide the agent loop, tool execution, and runtime, unlike the client SDKs, where you send and handle each request yourself.